Calls on `client.beta.memory_stores.memories` in the Claude API Python SDK come from application code on the host, not from the agent. They operate on a Claude Managed Agents memory store (public beta), a workspace-scoped collection of small text documents that persists across sessions. Inside a session, the agent works on the same documents with ordinary file tools such as `read`, `write` and `edit`. The host-side methods are meant for review workflows, for correcting bad memories and for seeding a store out-of-band. The SDK sets the `agent-memory-2026-07-22` beta header on these calls automatically, and adding `managed-agents-2026-04-01` to them returns a 400.